**Multiple cache breakpoints in Claude prompt caching**

Multiple cache breakpoints split a Claude Messages API prompt into separately cached segments, each ending at a block marked with `cache_control`. A request can use all four breakpoints: one on the last tool definition, one on the static system instructions, one on the retrieval-augmented generation (RAG) documents, and one on the final user message. This layout suits RAG applications with large document contexts, agent systems that use multiple tools, long-running conversations that need to maintain context, and applications that optimize different parts of the prompt independently.